An internal-tools administrator is modernizing the company's MCP server, but some teams use clients from the 2024-11-05 era that can't be updated this quarter. He wants them to keep working through the change.

The Model Context Protocol (MCP) specification, revision 2026-07-28, describes how a server stays compatible with the deprecated HTTP+SSE transport from version 2024-11-05. A server that wants to support those older clients should keep hosting both endpoints of the old transport, the SSE one and the POST one, alongside the new MCP endpoint defined for Streamable HTTP. He considers merging the old POST endpoint with the new MCP endpoint to save a route. That combination is possible, but it may introduce unneeded complexity, so he leaves the two old endpoints as they are and adds the new one beside them.